Tomasz, the identity administrator at a game studio, has blocked out an afternoon to create a new Azure app registration, assuming that terminal users need one of their own to reach Microsoft Foundry.

He may not need it. In-app Entra ID sign-in in Claude Code 2.1.345 or later depends on the **Entra ID sign-in flow** value in the Enterprise Admin Console:

- **`device-code` or empty**: there is nothing more to register. The app registration needs **Allow public client flows**, which Claude Desktop also needs.
- **`browser`**: there is nothing more to register. Claude Code uses the redirect URI `http://127.0.0.1/callback`, already registered for Claude Desktop.

The exception is `broker`. With that flow, Claude Code signs developers in only after the admin allows browser sign-in in place of the broker, which needs a redirect URI ending in `/gateway-sign-in/callback`.